**Q: What can an agent draw or point with in Zoom Cobrowse?**

According to the customer support co-browsing guide in the partner-built Zoom plugin (`anthropics/knowledge-work-plugins`), agents have three annotation tools for guiding a customer visually. The pen tool highlights form fields. The rectangle marks important sections of the page. The pointer directs the customer's attention to specific elements.

The guide's scenarios show these tools in use. An agent helping with a long form highlights the next field to fill in, and an agent helping someone locate account settings uses the pointer to show the navigation path. The guide's customer page turns agent annotation on with the setting `allowAgentAnnotation: true`.